**Can't I just check the token inside my MCP tool handler and return an error there to make Claude show the login prompt?**

That won't start sign-in. With lazy authentication (OAuth deferred until a protected tool is called), Claude begins sign-in only when the HTTP request itself fails with `401 Unauthorized` and carries a `WWW-Authenticate` header. A tool handler has no way to produce that response, because by the time the MCP SDK is running a tool, anything the handler returns gets wrapped in a `200`. Claude treats a `200` with `isError: true` as an ordinary tool failure, passes the text to the model, and shows no auth prompt.

Move the check up into your HTTP handler. Inspect the parsed JSON-RPC body there and send the `401` before the request ever reaches the SDK.